A crossword publisher's clue-drafting job finishes in about three minutes, yet the temporary Claude API access it obtains stays valid for an hour. The developer would prefer access that expires soon after the job ends.

In Workload Identity Federation, the lifetime of the minted Anthropic access token is set on the federation rule (`fdrl_...`), the resource that binds an identity provider's issuer to a service account. The setting is `token_lifetime_seconds`. It accepts values from 60 to 86,400, or one minute to 24 hours, and defaults to 3,600, which accounts for the hour the developer sees.

Setting `token_lifetime_seconds` to 300 on the job's rule gives five-minute tokens. A run that goes longer can still continue, because the SDK reruns the exchange before the token expires. Values under 60 or over 86,400 fall outside the allowed range.